If an app's homepage is on a domain that hasn't been proven, most edits can't be submitted to Anthropic for review. A new app name, for example, has to wait until the homepage is on a proven domain. Taking away the logo or the homepage, when that is the entire change, can go ahead without the proof. This precondition belongs to the domain rules for Sign in with Claude OAuth apps, a beta service configured in the Claude Console.